A code-review bot worked for months, then began failing with 403 errors when its developer changed the model to `claude-opus-5-6`. Credentials and IAM roles hadn't changed. The bot calls Claude Models on Google Cloud (Google managed), the offering Google operates in Agent Platform.

The error text identifies the cause. On this offering, requests to Claude Opus 5.6 return a 403 error until data sharing is turned on, and the message includes `requires data sharing`. Data sharing is the setting that gives Anthropic access to prompts to this model and its responses. Projects approved to use the model with zero data retention are exempt.

To clear the error, the developer consents to the Advanced AI Safety Addendum in Model Garden, enables Claude Opus 5.6 on its model card, and sends a `setPublisherModelConfig` request for each location the bot uses.